Letting Claude read the integrated terminal panel's output was available in the Code tab of the standard Claude Desktop app before it reached third-party (3P) deployments. So were interactive Model Context Protocol (MCP) app widgets in the conversation, the composer's inline prompt suggestions and emoji autocomplete, and the Files panel with its Show in Files action. All of them came to 3P on 2026-08-25, in v1.37937.0.